A startup keeps all its Claude API work in the default workspace of Claude Console. After approval for advanced security work, the organization admin, Hana, planned to switch it on there for all the developers.

The Cyber Verification Program (CVP) can't be assigned to the default workspace, and it should reach only selected people. To turn it on in Claude Console, Hana does this:

1. Sign in as an organization admin, then create a new workspace or pick an existing non-default one.
2. Add only the users who should get the advanced cyber capabilities.
3. Open the Programs page and select the card for the approved tier, such as "Defense Access."
4. In the Workspaces table, turn on the Access switch for that workspace.

The workspace stays inactive until it meets the tier's requirements, so she also checks its row for items to fix.